Before every request to Claude Code, Hana, a data engineer, copies her pipeline folder to a backup directory in case the next change goes wrong. By afternoon she has a dozen copies.

Claude Code already keeps restore points, called checkpoints. One is created at each prompt she sends that starts a turn, and Claude Code snapshots the files Claude edits so that she can restore them. Running `/rewind` takes her back to an earlier point.

One limit matters for her work. If Claude runs a Bash command that changes a file, rewinding doesn't undo that change unless Claude had already used its file editing tools on the same file in that conversation. An output file that only a shell script touched stays as the script left it, so Hana should keep her own backup of such files.